Member, project, and artifact lookups in Claude Enterprise search boxes pass the typed name in the request URL. This happens in the web interface and in the apps, so switching from one to the other doesn't avoid it. An organization with a customer-managed encryption key (CMEK) should know that the text might be recorded in logs outside its key. Those three item types are examples of what such search boxes find by name.